A validator operator wants TRES Finance to follow one wallet's native coin on Arbitrum by daily changes in its balance.

TRES calls this balance rollup, or balance diff: activity tracking based on balance differences for specific assets. The tres-settings-management skill of the TRES Finance plugin for Claude Code enables it by passing `balanceRollupSettings` to the `setPlatformSettings` mutation of the TRES MCP GraphQL API:

```graphql
mutation {
  setPlatformSettings(
    platform: ARBITRUM
    internalAccountId: 714128
    balanceRollupSettings: {
      assetIdentifiers: ["native"]
      interval: DAILY
    }
  ) {
    settingsId
    platformSettings {
      balanceRollupSettings { assetIdentifiers interval }
    }
  }
}
```

The `assetIdentifiers` list decides which assets are tracked. The value `"native"` stands for the chain's native asset, which is what this operator needs. For tokens, the list holds their contract addresses instead.